**How to review a counterparty's markup with Claude for Word**

Claude for Word, Anthropic's add-in for Word, can be asked to go through the edits that the other party has marked on a document. Anthropic announced this redlining experience on December 16, 2026, in a Claude changelog entry tagged Legal. Redlining means editing a document so that each change is shown as a tracked change, which can later be kept or discarded.

First, check the plan. The editing and redlining experience is offered in the Claude for Word add-in to users on the Pro, Max, Team, and Enterprise plans.

Second, work in tracked changes mode. That mode is the condition under which each of Claude's edits comes back as a tracked change.

Third, ask Claude for Word to work through the counterparty's markup. A lawyer holding a draft agreement that the other side has returned with edits, for example, can ask Claude for Word to go through those edits.

Fourth, go to the list. Claude for Word puts its redlines together in one place, which is where the review happens.

Finally, decide on each change. The user, not Claude, accepts or rejects every tracked change on the list, one by one. In the example, the lawyer might accept some of Claude's edits to the agreement and reject others.